A retail-analytics startup has just been acquired, and its new owner may move the demand-forecasting service to another cloud. The service gives Claude Sonnet 4.6 (`claude-sonnet-4-6`) a fixed token allowance for reasoning, and Mei must report where that capability is offered and at what status.

The capability is extended thinking, set with `budget_tokens`. Its status is stable on each of these platforms:

- Claude API
- Claude Platform on AWS
- Amazon Bedrock
- Amazon Bedrock (bedrock-runtime)
- Microsoft Foundry
- Claude Models on Google Cloud (Anthropic managed)
- Claude Models on Google Cloud (Google managed)

Mei's report should add one caution. Stable status on a platform doesn't change the fact that extended thinking is a deprecated setting for earlier models, and the migration path leads from `budget_tokens` to adaptive thinking and effort.